`response.headers.get(...)` reads request IDs from a Claude Platform on AWS call made through `with_raw_response` on the Python SDK's beta `AnthropicAWS` client. `x-amzn-requestid` is the AWS request ID and `request-id` is the Anthropic request ID. Calling `response.parse()` afterward yields the message.

```python
from anthropic import AnthropicAWS

client = AnthropicAWS()

response = client.messages.with_raw_response.create(
    model="claude-opus-5-6",
    max_tokens=1024,
    messages=[{"role": "user", "content": "Hello!"}],
)

print(response.headers.get("x-amzn-requestid"))
print(response.headers.get("request-id"))

message = response.parse()
print(message.content)
```